Signed or unsigned is the choice to make once a project has settled on 8-bit integers for its Voyage AI embeddings. With the signed form, values in the returned list run from -128 up to 127. The unsigned form has no negatives, starting at 0 and ending at 255. Each integer takes a single byte either way. On Voyage AI models that support these data types, the `output_dtype` parameter selects the signed range with `int8` and the unsigned range with `uint8`.